Every time Amara asks Claude Code to prepare a database migration, she pastes in the same block of instructions from a note on her desktop. The note describes how her team names migration files and what to check before finishing. On busy days she forgets to paste it, and the result ignores the team's habits.

Skills fit this problem. A user can write a skill, and Claude Code follows it when a task calls for it. Amara's migration instructions apply to one kind of task only, so a skill about migrations would be followed when migration work comes up. To learn how to write one, she can go to Claude Academy's "Build with Claude" collection at https://academy.claude.com/collections/build-with-claude, which includes material on writing skills that Claude Code follows.